Changing only the display value won't clear the 400 error that a HIPAA-enabled organization gets on the Claude Messages API, because any request that sends `thinking-display-titles-2026-12-01` is rejected. Removing only the header fails too, since `"titles"` without it also returns a 400. Both changes are needed: omit the header and use another display value. The beta feature behind the header, thinking titles, streams status lines while Claude thinks and isn't eligible for HIPAA readiness.